Every slide in a corporate development director's board deck is titled with a label such as "Market Overview," and none says where its data came from. She wants a layout her team can apply to each page about competitors.

The competitive-analysis skill of the Market Researcher plugin, in Anthropic's anthropics/financial-services repository, defines a slide structure template in references/schemas.md. It has three parts. At the top is a headline that states an insight rather than a topic, marked in the template as "[Insight headline, not topic]". The main content fills the middle. A footer line at the bottom gives the citation and its date in this form:

```
Source: [Citation] ([Date])
```

Under this template, "Market Overview" would be replaced by a headline stating what the slide's content shows, and each slide would end with its citation followed by the date in parentheses.